**What's wrong with running the agent loop in the same container as its files?**

Anthropic's Applied AI team traces several production hurdles for agents to that common architectural choice, where the harness that calls Claude lives inside the same container as the filesystem it works on. The team names three consequences. First, the container has to spin up before Claude can think, so there is a startup cost to pay. Second, the agent and its code execution sit right next to your credentials. Third, when the container dies, the run dies with it. Claude Managed Agents addresses these problems by running the harness separately from the sandbox where code executes.